**What tools does the Spark plugin list for Claude?**

The Spark plugin's listing in the Claude marketplace names 19 tools:

```
accounts
folders
emails
search
thread
attachment
events
event
availability
contacts
team
meetings
meeting
templates
template
draft
comment
action
contact-action
```

Several come in plural and singular pairs: `events` and `event`, `meetings` and `meeting`, `templates` and `template`. According to the listing, tools are discovered dynamically when Spark Desktop is running, so Claude sees what is actually available. Write and send capabilities work only where you have enabled them.